`voyage-context-4` handles chunk-level and document-level retrieval, where a chunk is a piece of a larger document. `voyage-multimodal-3.5` answers a different need, covering text, images, and video. Both are embedding models from Voyage AI by MongoDB, a provider that developers on Claude Platform can use because Anthropic has no embedding model of its own. They are recommended for these cases separately from the general-purpose `voyage-4` models.